An office manager named Priya is writing a short note for coworkers about add-ons they might use with Claude for stocking the shared kitchen. For the grocery delivery option, she wants to state exactly which tools come with it, using their real names.

The option she is describing is Shipt, a plugin in the Claude marketplace. Under the heading "Tools," its listing at claude.com/marketplace/plugins/shipt names two: Browse and Shop. Those are the names Priya can put in her note.

The listing gives the two tool names without individual descriptions. For what the plugin does overall, Priya can draw on the listing's summary, which says that Shipt helps users find available grocery retailers, browse products, build and edit a private cart, and continue checkout in the Shipt shopping experience through Claude. Her note can pair that summary with the two names, Browse and Shop.